A hobbyist programmer assumes that checking a web interface means launching the app first and leaving it open in another window. He wants to know whether that step is needed before running the checks on a demo he forked.

For the Browser Use Demo in Anthropic's claude-quickstarts repository, it is not. The demo's interface is built with Streamlit, and its tests mock all Streamlit components, replacing them with stand-ins, so that testing works without a running Streamlit server. The mocked components include `st.session_state` and `st.chat_message`, the output calls `st.markdown`, `st.write`, `st.error`, `st.code` and `st.image`, and also `st.chat_input` and `st.stop`.

The complete Streamlit mocking setup is provided by the `mock_streamlit` fixture in `conftest.py`. With the test dependencies installed, he can simply run `pytest tests/`.